A cost dashboard for a code-review bot estimates reused prompt text at one tenth of the input price for every model, and its figures run high for some of them. The cause is the single hard-coded ratio. On the Claude API, the price of a cache hit (reading a prompt prefix from the prompt cache) differs by model.

The multiplier on the base input price is 0.025x for Claude Fable 5.2, Claude Mythos 5.2, Claude Fable 5.1 and Claude Mythos 5.1. It is 0.05x for Claude Opus 5.6, Claude Opus 5.5, Claude Sonnet 5.6 and Claude Sonnet 5.5. All other Claude models use the standard 0.1x.

The dashboard needs a multiplier per model. Claude Opus 5.6 has a $4 base input price per million tokens, so its cache hits cost $0.20, half of the $0.40 that the fixed ratio predicted.